One tool in a restaurant's kitchen assistant places produce orders. The developer wants to count how much of Claude's earlier reasoning gets lost in long chats, without a crate of lettuce arriving by accident.

Under preserved thinking on the Claude Messages API, `thinking` blocks remain valid only while the `system` prompt, `tools` and prior messages are unchanged. The Measure step of this `claude-api` skill subcommand in Claude Code shows the losses:

```text
/claude-api preserved-thinking-migration
```

It replays her captured sessions with `"drop_block"` and reports which conversations lose `thinking` blocks, at which turn, and why.

No order goes out, because every replay sets `tool_choice` to `none` and no tool runs. Each replay requests only a few output tokens, yet it is still a real request billed at the model's normal rates. The skill states the cost and asks for her approval before sending.